`ADDITIONAL_GUARDRAILS` and `EXAMPLES` both address unsold products in Anthropic's Python insurance chatbot for the Claude API. The first constant, a list of conduct rules, says: "If asked about an insurance type we don't offer, politely state that we don't provide that service." The second, a set of sample dialogues, acts the rule out and adds a pointer to car and electric car insurance:

```text
<example 1>
H: Hi, do you offer commercial insurance for small businesses?

A: Ah! Unfortunately, we don't offer commercial insurance at this time.
However, we do provide a range of personal insurance products including car insurance and electric car insurance.
Would you like to know more about these offerings?
</example 1>
```